**Q: My MCP server sits at a URL and wants a bearer token plus a custom header. I think I can just pass `-H` twice to the evaluation script. Will that work?**

Yes. In the harness from Anthropic's mcp-builder skill, `-H` adds an HTTP header and is repeated for more than one, while `-u` gives the server URL. The server must already be running. For an SSE (Server-Sent Events) server, with a placeholder URL and token:

```bash
python scripts/evaluation.py \
  -t sse \
  -u https://example.com/mcp \
  -H "Authorization: Bearer token123" \
  -H "X-Custom-Header: value" \
  evaluation.xml
```

A Streamable HTTP server uses `-t http` with the same flags:

```bash
python scripts/evaluation.py \
  -t http \
  -u https://example.com/mcp \
  -H "Authorization: Bearer token123" \
  evaluation.xml
```